**Q: I thought the Claude Code GitHub Action could only talk to Anthropic's API. We'd like inference to go through our own cloud account. Are we stuck?**

You aren't. Calling the Claude API directly, with your API key or OAuth token, is only the default behavior. The action can send inference through your own cloud account when you set the input that matches your provider under `with:` in the `anthropics/claude-code-action` step:

| Provider | Input |
| - | - |
| Amazon Bedrock | `use_bedrock: "true"` |
| Google Cloud's Agent Platform | `use_vertex: "true"` |
| Microsoft Foundry | `use_foundry: "true"` |

Watch the Google entry: the input for Agent Platform is named `use_vertex`. Besides setting the input, complete the provider setup described in the guide "Use Claude Code GitHub Actions with cloud providers".